`NODE_EXTRA_CA_CERTS` points Claude Code at a file of custom Certificate Authority certificates. When the file can't be loaded as a whole, Claude Code shows one of two warnings:

* `Claude Code used only the certificates that it could read in full from the NODE_EXTRA_CA_CERTS file`
* `Claude Code ignored all of the NODE_EXTRA_CA_CERTS file: it holds no certificate that Claude Code can read`

Each warning's full text says how to fix the file. Connections needing a skipped certificate can fail, unless that certificate is also in the CA certificate store (by default the bundled Mozilla set plus the OS store), where it still works.